**Q: The workflows in my Agent Skill have grown to dozens of steps across several task types. Doesn't it all have to stay in `SKILL.md` for Claude to use it?**

No. Once workflows get large or complicated, with many steps, consider moving them out into their own files and instructing Claude to read whichever file matches the current task. Claude reads a Skill's additional files only as needed, whereas every token in `SKILL.md`, the Skill's main file, competes with other context once it is loaded. For example, a document Skill could keep its creation steps in one file and its editing steps in another, with `SKILL.md` saying which to open for each kind of request. Link each file directly from `SKILL.md` so references stay one level deep.